Fully withdrawing Claude's permission to a personal Microsoft account requires a visit to account.microsoft.com/privacy/app-access, because that permission remains active on Microsoft's side even after the account is disconnected in Claude. A user who only wants to stop one capability, email search for example, has a smaller option and can block that tool alone. Blocking tools and disconnecting are both ways to manage the Microsoft 365 connector.